**If I set `dispatcher.retentionDays` today, the clock starts today and files are gone exactly N days later. Correct?**

Both halves are off. In self-hosted Claude Managed Agents on Kubernetes, this `cma-values.yaml` setting lets the dispatcher delete a session's `/workspace` volume after its sandbox has been stopped that many days. Days stopped before you set it count as well, so deletions can begin within about 5 minutes of applying the value.

It is also no exact deadline, since the dispatcher can hold a volume longer. When a session's files must go, archive the session.

To pick the number, add the longest time a session waits for a message to your longest outage, and choose more days than that total.